**This is confusing me. Claude Tag quoted an article in our Slack thread, so I asked it to open the link for more detail, and it said it couldn't. How can it quote a page it can't open?**

Two separate actions are involved. When Claude Tag runs a web search, the search returns content from the matching pages, and Claude reads and cites that content. The quote you saw came from there. Opening a URL is a fetch made from the sandbox, the isolated environment where Claude works on the thread's task, and a fetch succeeds only if the host is allowed. This holds for a link you pasted and for a link the search returned. Your article surfaced in search, but its host isn't allowed for a fetch.